Novelists use a worldbuilding app to generate character timelines from their manuscripts with the Claude API. One timeline has a character leaving home at nineteen in the first section and at twenty-two in the last. So far the developer has accepted each first response as final.

Iterative refinement suits this problem. Claude's output becomes the input to a follow-up prompt, which asks Claude to verify or expand on its previous statements. That second pass can catch and correct inconsistencies.

```text
<manuscript>
{{MANUSCRIPT}}
</manuscript>
<timeline>
{{TIMELINE}}
</timeline>

You wrote this timeline earlier. Verify each statement in it and correct any inconsistencies.
```

The technique targets hallucinations, which are passages that are factually incorrect or inconsistent with the given context. It reduces them, but some can survive a follow-up pass, so critical information still calls for validation.